**Naming the entry for a ticket-search tool**

You want to disable a ticket-search tool, or hold its calls for approval. The tool is `search_tickets`, and it belongs to `tickets`, a target behind an Amazon Bedrock AgentCore Gateway. Claude Managed Agents on Amazon Bedrock, which is in beta, applies a per-tool entry in an MCP toolset's `configs` (`Configs` in C# and Go) only on an exact match with the gateway's name for the tool. The gateway joins target and tool with three underscores, so the entry must be named:

```text
tickets___search_tickets
```